The competitive-brief skill is part of the Marketing plugin in Anthropic's knowledge-work-plugins GitHub repository. It researches competitors and produces a structured comparison of their positioning and messaging, along with content gaps, opportunities and threats. The analysis it generates spans four dimensions of each competitor: positioning, messaging, content strategy and market presence. Its instructions are kept in the file `marketing/skills/competitive-brief/SKILL.md`.